Picture a `bash` command that rewrites a memory file early in a session on a self-hosted Claude Managed Agents worker (beta). Subsequent tool calls see the rewritten text while that worker continues serving the session, because no automatic restoration takes place. Should the same file gain a new version in the hosted store during that period, the local edit is overwritten with it at the worker's next sync. This is how the local copy of a store attached as `read_only` behaves.